A head of research, Denise, is training two new associates. She wants them to understand, in order, what happens when Claude keeps the record of an investment case up to date.

She walks them through the thesis-tracker skill from the equity-research plugin in Anthropic's anthropics/financial-services repository. Its workflow has five steps:

1. Define or load the thesis, the core argument for a long or short position.
2. Update log: record each new data point and its effect on the thesis.
3. Thesis scorecard: compare each supporting argument's original expectation with its current status.
4. Catalyst calendar: track upcoming events that could prove or disprove the thesis.
5. Output: produce a summary in concise markdown or a Word document.

The final summary draws on the earlier steps, since it contains the scorecard, recent updates and the current conviction level.